Farah merged a new folder, `.claude/classifiers/change_risk/`, and has waited a day, but no pull request shows a risk rating. In Claude Approvals (public beta, Team and Enterprise plans), defining a custom classifier isn't enough to run it. A `repo/` classifier runs on a pull request only if a matching rule names it in one of four places: the rule's `if`, an override's `if`, a `reuse` condition, or `advisory`.

She names it in an override in `.claude/approvals.yml`:

```yaml
version: 1
rules:
  - purpose: "Two people. One is enough when the risk is low."
    paths: ["**"]
    verdict: { claude: comments, seats: 2 }
    override:
      - { if: "repo/change_risk = low", verdict: { claude: comments, seats: 1 } }
```

On a pull request from a fork, `repo/` classifiers don't start before a maintainer vouches for the commit.